Writing the setup README for a classroom quiz platform, a tech lead reaches the dependencies step. The question generator is Python, the teacher dashboard is TypeScript and the grading service is C#. All three will reach Claude through Google's Agent Platform.

That route is Claude Models on Google Cloud (Google managed), and the Anthropic SDK needs one install command in each of these languages.

Python, using the `vertex` extra:

```bash
pip install -U "anthropic[vertex]"
```

TypeScript:

```bash
npm install @anthropic-ai/vertex-sdk
```

C#:

```bash
dotnet add package Anthropic.Vertex
```

Each command installs the package that provides the client for this offering. The client is called `AnthropicVertex` in Python and TypeScript, and `AnthropicVertexClient` in C#. It authenticates with Application Default Credentials, so the README should mention that `gcloud auth application-default login` might be needed.